To cover an embedded Zoom meeting feature on Android, iOS, macOS and Unreal, the partner-built Zoom plugin for Claude strings six of its skills together. It begins with the root skill `meeting-sdk`, continues through `meeting-sdk/android`, `meeting-sdk/ios`, `meeting-sdk/macos` and `meeting-sdk/unreal`, and ends with `oauth`. This ordered sequence is the skill chain of the use case named "Native Meeting SDK Multi-Platform Delivery."